A link to the official Zoom CoBrowse SDK docs may turn out to be stale or answer with a 404. Two remedies apply. For reading, prefer the curated material under `references/`, which is intended to hold steady when outside URLs move. For code that works, begin with an official sample repo referenced by the skill and adapt it to the stack in use. Both pieces of advice come from the troubleshooting guide of the cobrowse-sdk skill in the Zoom plugin for Claude.